Tomás manages Claude in Slack for a food delivery company that keeps separate bundles for its support team and its operations team. Both teams need Claude to reach internal systems, and he wants to avoid setting up the same thing twice.

Whether he can reuse a connection depends on its type. Claude Tag's federated agent access lets Claude prove its identity with a short-lived signed token, and each connection applies wherever its bundle applies. A gateway, which is a service the company runs to verify the token and forward requests to internal systems, can be added to more than one bundle. Tomás can therefore put one gateway in both teams' bundles.

An AWS role or an authorization server is different: each is connected in one bundle only. For those, the places where that single bundle applies determine where Claude uses the connection.